**My log parser labels every Claude API response "request changed" or "request unchanged" using cache diagnostics and cache reads. Are there responses it should skip?**

Yes. Pairing the `diagnostics` field with `usage.cache_read_input_tokens` is meaningful only on turns that passed a real `previous_message_id`, the `id` of an earlier response. Have the parser skip these cases:

- The first turn, sent with `previous_message_id: null`.
- `{"cache_miss_reason": null}`. The comparison was still pending, so check the next turn.
- A `cache_miss_reason` whose `type` is `previous_message_not_found` or `unavailable`. No comparison was produced in either case.

What remains is `diagnostics: null` or one of the four `*_changed` types (`model_changed`, `system_changed`, `tools_changed`, `messages_changed`), and those can be interpreted against high or low cache reads.